A research associate named Tomás has finished forecasting a retailer's selling costs and now needs to lay out its back-office overhead. He wonders whether he can copy the same rows.

He can copy nearly all of them. The initiating-coverage skill, part of the equity-research plugin in Anthropic's financial-services repository, gives a General & Administrative (G&A) template in Task 2 (Financial Modeling):

```
G&A Headcount
G&A Comp per head
G&A Personnel Costs
G&A Other Costs
Total G&A
% of Revenue
```

The layout follows the Sales & Marketing template: headcount, compensation per head, personnel costs, other costs, a total, and that total as a share of revenue. One row is different. The Sales & Marketing template includes a Marketing Spend line, and the G&A template does not, so Tomás's overhead block has six rows where the selling block has seven.